**Is there a real example from Anthropic of a plugin that bundles skills with MCP servers? How big is it?**

Anthropic points to its data plugin for Cowork. As described in the April 22, 2026 post "Building agents that reach production systems with MCP," the plugin consists of 10 skills and 8 MCP servers, covering apps such as Snowflake, Databricks, BigQuery and Hex, among others. The MCP (Model Context Protocol) servers give Claude access to tools and data in those systems, and the skills give it the procedural knowledge to run workflows with them. Anthropic offers it as an illustration of the plugin pattern, in which skills and servers are packaged in one distribution.